**Q: I want my MCP server to run inside my Python app's own process instead of as a separate program. Which config type covers that in the Claude Agent SDK?**

`McpSdkServerConfig` does. In the Python Agent SDK it is the configuration for an in-process MCP (Model Context Protocol) server, and you create one with `create_sdk_mcp_server()`. The type is a `TypedDict` with three fields: `type` is always the literal `"sdk"`, `name` is a string, and `instance` holds the MCP Server instance itself.

```python
class McpSdkServerConfig(TypedDict):
    type: Literal["sdk"]
    name: str
    instance: Any  # MCP Server instance
```

There is no `command` or `url` field here, since the config carries the server object directly.